**Approve button blocked in Chrome but working in Safari or Firefox (Claude apps gateway)**

During Claude apps gateway sign-in, Chrome may refuse the Approve button with "Refused to send form data … violates … Content Security Policy directive: form-action" while Safari or Firefox complete the same page. The cause is an identity provider that redirects to a second host missing from the allowlist, combined with Chrome checking `form-action` on every hop of the redirect chain. The Console in Chrome DevTools, opened on the Approve page, reveals the blocked origin. List that origin, and any other extra origin in the chain, in `oidc.form_action_origins`.